# The Life of a Salesforce Bulk API 2.0 Job

Bulk API 2.0 is meant for loading or exporting tens of thousands to millions of rows, according to the Salesforce API reference in the salesforce-api skill of Anthropic's claude-tag-plugins repository. It runs asynchronously, so a job passes through stages: create it, upload data or wait, poll, and download results.

## An ingest job (loading data)

**Stage 1, creation.** `POST /jobs/ingest` opens the job with this body:

```
{object, operation:"insert"|"update"|"upsert"|"delete"|"hardDelete", externalIdFieldName?, contentType:"CSV", lineEnding}
```

**Stage 2, upload.** The CSV goes to `PUT /jobs/ingest/{jobId}/batches` with `Content-Type: text/csv`.

**Stage 3, start.** Processing begins when `PATCH /jobs/ingest/{jobId}` sends `{state:"UploadComplete"}`. Sending `{state:"Aborted"}` cancels the job instead.

**Stage 4, polling.** `GET /jobs/ingest/{jobId}` reports a status such as `InProgress`, `JobComplete` or `Failed`.

**Stage 5, results.** Processed rows come back as CSV from `GET /jobs/ingest/{jobId}/successfulResults`. The sibling paths `/failedResults` and `/unprocessedrecords` cover the rest.

## A query job (exporting data)

**Stage 1, creation.** `POST /jobs/query` takes the SOQL statement in its body:

```
{operation:"query"|"queryAll", query:"SELECT ..."}
```

**Stage 2, polling.** `GET /jobs/query/{jobId}` shows the job's status.

**Stage 3, download.** `GET /jobs/query/{jobId}/results` delivers CSV and accepts the `locator` and `maxRecords` parameters. The `Sforce-Locator` header is the continuation token that pages through the output.